**`usage.requests` in Get Token Usage By Dimension**

`usage.requests` is a number or null that counts the API requests within a row's scope in the response from the Claude API's beta endpoint `GET /v1/organizations/analytics/usage`. There is one exception: for sandbox or code-execution events, the field counts execution spans rather than HTTP requests. Those rows surface with `product: null`, where `product` is the product surface that produced the usage. The endpoint is not available to organizations with HIPAA readiness enabled.